Kofi, who looks after marketing software at an outdoor-gear retailer, has been asked to list exactly what a new ad agent can call before the team adopts it. The Claude marketplace listing for Adspirer Social Ads, a paid social agent for Meta Ads (Facebook and Instagram) and TikTok Ads, names ten tools:

```
activate_ad_accounts
competitor_ads_research
get_connections_status
get_meta_campaign_performance
get_tool_schema
get_usage_status
meta_ads_read
meta_ads_write
tiktok_ads_read
tiktok_ads_write
```

Each platform has a read tool and a write tool: `meta_ads_read` and `meta_ads_write` for Meta, `tiktok_ads_read` and `tiktok_ads_write` for TikTok. The listing describes the agent as having full campaign read and write access, and it states that new campaigns start paused.